**Not every scan result can be overridden**

Having permission to allow versions in a Claude Enterprise organization doesn't make every result of the skill and plugin security scan overridable. An administrator who opens a skill or plugin from the **Inventory** tab or the **Plugins** page, expecting to select **Allow anyway…**, may find that this particular result is excluded. In that case the banner states: **This kind of scan result can't be allowed.**